An output of 180K tokens cannot come back from a synchronous Messages API request to Claude Sonnet 4.6, because that path tops out at 128K output tokens. The way around the limit is to change how the request is sent. Submitted through the Message Batches API, it can return as many as 300K output tokens, provided it opts into the beta through the header `output-300k-2026-03-24`.